How often your runs get close to the concurrency ceiling decides whether the larger server size is recommended for self-hosted Claude Managed Agents. With dynamic workflows (beta), agent-written scripts start many agents, and one server runs up to 128 of them simultaneously under the default `scheduler.max_concurrent_turns`. If getting near 128 is a frequent event, the guidance applies: 4 vCPUs and 8 GiB of memory for each server, plus a further 1 GiB where the Files API is used.